**Q: `permissions.defaultMode` is set in my Claude Code settings but has no effect. The value looks right. Why?**

Check your environment for the variable `CLAUDE_CODE_SUBPROCESS_ENV_SCRUB`. While it is set, Claude Code ignores the `permissions.defaultMode` setting, even when the value you gave is correct. Claude Code reports the conflict in one of two wordings:

```
defaultMode ignored · CLAUDE_CODE_SUBPROCESS_ENV_SCRUB set
permissions.defaultMode doesn't apply while CLAUDE_CODE_SUBPROCESS_ENV_SCRUB is set
```

If either message appears, editing the `defaultMode` value won't change anything, because the environment variable is the reason the setting is ignored. The two can't both be in effect at the same time.